Lena, a technical writer, wants Claude to swap an outdated phrase in a specification without rewriting the whole document. Her Model Context Protocol (MCP) server, built with version 1 of the MCP Python SDK, holds texts in a dictionary named `docs`.

A find-and-replace tool fits. Here `mcp` is her `FastMCP` server and `Field` comes from Pydantic:

```python
@mcp.tool(
    name="edit_document",
    description="Edit a document by replacing a string in the documents content with a new string."
)
def edit_document(
    doc_id: str = Field(description="Id of the document that will be edited"),
    old_str: str = Field(description="The text to replace. Must match exactly, including whitespace."),
    new_str: str = Field(description="The new text to insert in place of the old text.")
):
    if doc_id not in docs:
        raise ValueError(f"Doc with id {doc_id} not found")

    docs[doc_id] = docs[doc_id].replace(old_str, new_str)
```

The three string arguments are the document ID, the text to find and its replacement. The `old_str` description warns Claude that the match has to be exact, whitespace included, and a missing document raises `ValueError`.